`mid-conversation-output-config-2026-07-01` is the Claude API beta for per-message effort, in which a `role: "system"` message with `content: []` and `output_config: {effort: ...}` changes effort for later turns. It is supported on Claude Fable 5.2, Claude Mythos 5.2, Claude Fable 5.1, Claude Mythos 5.1, Claude Opus 5, Claude Opus 5.6, Claude Opus 5.5, Claude Sonnet 5.6, Claude Sonnet 5.5, and Claude Haiku 5.5 with thinking on. Platform availability should be checked separately from the model list.